**An install error on Windows that points to the wrong shell**

A game developer pastes a command on her Windows PC and gets `The token '&&' is not a valid statement separator`. Her colleague, at the next desk, sees `'irm' is not recognized as an internal or external command`. Both were installing Claude Code, and each used the command meant for the other shell.

The `&&` error means that she is in PowerShell and ran the CMD command. She needs the PowerShell one:

```powershell
irm https://claude.ai/install.ps1 | iex
```

The `irm` error means that he is in CMD and ran the PowerShell command. He needs the CMD one:

```batch
curl -fsSL https://claude.ai/install.cmd -o install.cmd && install.cmd && del install.cmd
```

The prompt tells the shells apart: PowerShell shows `PS C:\`, and CMD shows `C:\` without the `PS`.